# Artifact activity in the Claude API's organization analytics

Among the beta analytics endpoints of the Claude API is Get Artifact Activity, reached with `GET /v1/organizations/analytics/artifacts`. It reports how much artifact creation took place in an organization on one given day, and it breaks that activity out by the MIME type of the artifacts. An API key can call it only if the key carries the `read:analytics` scope.

The result is organized as a cube, meaning a table with a row for a combination of dimension values. The two base dimensions are `artifact_type` and `is_shared`, and the endpoint returns the full (`artifact_type`, `is_shared`) cube for the organization. Two query parameters reshape it. The `group_by[]` parameter breaks the cube out further, per product, per member or per RBAC (role-based access control) group. The `filter[]` parameter narrows the scope of what the cube covers.

A response has two top-level members. The `data` member is an array of `BetaAnalyticsArtifactActivity` rows, and `next_page` is either a string or null. This example body, with placeholder values, shows the row fields:

```json
{
  "data": [
    {
      "artifact_type": "artifact_type",
      "artifacts_created_count": 0,
      "distinct_user_count": 0,
      "is_shared": true,
      "published_artifacts_created_count": 0,
      "product": "product",
      "rbac_group_id": "rbac_group_id",
      "rbac_group_name": "rbac_group_name",
      "user_id": "user_id"
    }
  ],
  "next_page": "next_page"
}
```

Three of the fields are counts: `artifacts_created_count`, `published_artifacts_created_count` and `distinct_user_count`. The others label the row with its artifact type, sharing flag, product, group and user.